Three questions come up before a GitHub-hosted plugin marketplace is synchronized into claude.ai. Is `marketplace.json` well-formed? Which plugins would be left out of the sync, and why? Which plugins carry warnings? A single report answers all of them, and it is what Validate Plugin Marketplace Repository returns. The endpoint belongs to the Plugins API, works on public GitHub repositories, and is limited to Claude Enterprise organizations that do not have HIPAA readiness enabled.